**Q: If the downtime export is missing, the pulse trend in claude-for-manufacturing still shows quality for that day, right?**

Yes, that is what the worked example in the plugin's pulse day record contract shows. A missing downtime export does not blank the whole day. In the sample record `Fairview_2026-08-31`, the export did not land, so the figures that depend on it are null, but quality could still be computed:

```yaml
oee: null
quality: 0.981
downtime_minutes_total: null
```

The trend on the Operations Command Center dashboard therefore shows a gap on 31 August for OEE and for downtime, and it plots a point for quality. The pulse day record is the per-site, per-day history that the `morning-plant-pulse` skill writes and later runs read to draw that trend.